# Worked example: a first day on Claude Code 2.1.339

Priya's team uses Claude Code, Anthropic's agentic coding tool, through Bedrock, and she has just set up version 2.1.339.

She opens `/model` in the terminal and finds Haiku 5.5 listed. This release added it on Bedrock, and on Vertex and Foundry as well.

Next she installs a plugin by typing a command of this form:

```
/plugin install <name>@<marketplace>
```

No details screen opens, because 2.1.339 installs the plugin at user scope as soon as the command is typed. Her open session loads it without asking, and she doesn't need `/reload-plugins`. Later she has Claude edit a different plugin, one loaded from a local marketplace folder. That edit asks first, as it now does in default and accept edits modes.

While Claude works, she begins typing her next message. A permission prompt comes due but waits, since prompts and questions now hold while a message is unsent. She could send or clear her text, and she chooses to stash it with Ctrl+S and then answers.

After lunch she installs the VS Code extension. As a new install, it starts in the panel's new look. She searches the chat with Cmd+F on her Mac (Ctrl+F elsewhere), asks Claude to rename the session, and fills in a form when an MCP server requests her input. When Claude suggests a follow-up task, one click starts it in a new session. Turning off `claudeCode.newLook` in the settings would take her back to the earlier look.